**Switching to another microphone when speaking to Claude in Office**

A user with more than one microphone may want Claude to listen through a different one. Hovering over the microphone icon in the chat input reveals an arrow, and clicking that arrow is the way to select another microphone. The choice is for dictation, the Claude for M365 feature for spoken prompts, which runs in desktop Excel, PowerPoint, Word, and Outlook when the organization has direct Claude authentication.